A process engineer at a dairy wants a warning when a cooling unit drifts, wants raw readings reshaped without manual work, and has been asked what new monitoring software would cost before anyone approves it.

IronFlock, a connector in the Claude marketplace, lists capabilities that match each need. Users can configure alarms and automated data transformations, which handles the warning and the reshaping. Users can discover industrial IoT (Internet of Things) applications and estimate deployment costs, which gives him candidates and a figure to bring to his manager. The listing adds that users can interact with connected machines through application-specific tools.

He works through Claude once the connector is added: setting up the alarm, defining the transformation, then looking for applications and a cost estimate. He needs an IronFlock account and API key to do so.